`citation.start_page_number - 1` and `citation.end_page_number - 2` convert a Claude API `page_location` citation, the type returned for PDFs, into the 0-based page indexes that PyMuPDF expects. The start drops by one because citation pages count from 1. The end drops by two because it also points one past the last cited page. The Claude Cookbook's Citations notebook (Python SDK, `claude-sonnet-5-5`) then visits each page in the range.

```python
import fitz  # PyMuPDF

doc = fitz.open(pdf_path)
start_page = citation.start_page_number - 1
end_page = citation.end_page_number - 2
for page_num in range(start_page, end_page + 1):
    page = doc[page_num]
```